**Worked example: finding your place and planning the finish**

A teacher opens Claude Academy and lands on a lesson called "Explore!". The header reads "Lesson 4 of 10 · AI Fluency for pK–12 Educators". She wants to know where she stands and what the end of the course looks like.

*How much remains?* The course has 10 lessons in total. Once she completes the fourth, six lessons are left.

*What came just before?* "Explore!" closes the part named "Introduction and AI Fluency framework". The two earlier lessons in that part are "Welcome to AI Fluency for educators" and "The 4D Framework", and the previous-lesson link on "Explore!" points to the latter. If she skipped them, those are the two to revisit.

*How does the course end?* Two parts close it, each with one lesson. "Tying it all together" sits under "Putting it all together", and "Closure and enrichment" sits under "Conclusion and badge".

*Is there anything besides lessons?* Yes. The outline also lists a Course Quiz and a completion badge at the very end.

Her plan follows from the outline. She finishes "Explore!", which is listed at 1 minute, and continues through the middle of the course. She then takes "Tying it all together" and "Closure and enrichment", and turns last to the quiz and the completion badge.